One PHP file that both prints Claude's streamed text and collects the final message draws on two namespaces of the Anthropic PHP SDK. Recognizing text fragments on a non-beta stream takes `RawContentBlockDeltaEvent` and `TextDelta`, which sit under `Anthropic\Messages` (beta streams use `Beta`-prefixed classes from `Anthropic\Beta\Messages`). Collecting the message takes the stream helper, which has a different home and is imported with `use Anthropic\Lib\Streaming\MessageAccumulator;`.